Sam runs a nightly script that calls Claude Code with `-p`, and he wants it to sit out a usage limit and carry on, as his interactive session does. He can't find an option for it.

There isn't one. The wait for a usage limit reset (Claude Code v2.1.234 or later) isn't offered at all in these cases:

- **Background sessions and `-p` runs**, where the menu row for waiting isn't available.
- **API keys, cloud providers, and usage-based billing**, where usage is metered per request.
- **An LLM gateway without a saved claude.ai login.**

Claude Code offers the wait only while a saved claude.ai login is the active credential. If Sam wants a task to resume after a reset, he runs it in an interactive session signed in with his claude.ai subscription and keeps that session open.